`Anthropic::Streaming::TextEvent` and `Anthropic::Streaming::InputJsonEvent` are event classes you can match while streaming from the beta tool runner in Claude's Ruby SDK. A `TextEvent` provides `event.text`, and an `InputJsonEvent` provides `event.partial_json`. To receive them, create the runner with `client.beta.messages.tool_runner(...)`, call `runner.each_streaming`, and iterate each yielded stream with `stream.each`.

```ruby
client = Anthropic::Client.new
runner = client.beta.messages.tool_runner(
  model: Anthropic::Model::CLAUDE_OPUS_5_6,
  max_tokens: 1024,
  tools: [CalculateSum.new],
  messages: [{role: "user", content: "What is 15 + 27?"}]
)

runner.each_streaming do |stream|
  stream.each do |event|
    case event
    when Anthropic::Streaming::TextEvent
      print event.text
    when Anthropic::Streaming::InputJsonEvent
      print event.partial_json
    end
  end
  puts
end
```